Clear hooks, specific proof and a truthful call to action are the three qualities that one Agent Skill aims for when it writes native captions for organic Facebook Page posts. The Claude marketplace listing for Facebook Posts Skills - Automations.app names this caption-writing skill facebook-post-copy-variants. Ads and Reels are outside its scope, as is publishing, because the skill serves organic Page posts only.